A product company already tags unreleased launch material with Microsoft Purview labels. The workplace administrator wants Claude connected to mail and shared drives while skipping anything that carries those tags.

The Microsoft 365 connector in Claude Desktop on 3P (third-party) supports this. In the `managedMcpServers` entry whose `server` is `microsoft365`, the `sensitivityLabels` array lists Purview labels to block. The block covers Outlook email, plus Word, Excel, PowerPoint, PDF and MP4 files in OneDrive and SharePoint.

```json
"sensitivityLabels": [
  { "labelId": "<label GUID>", "effect": "block" }
]
```

All devices should be updated first, because an older version blocks only files, or nothing. The entry's `tenantId` must be the tenant's GUID. Some content goes unchecked, including new files, new email, calendar events, Teams messages, site pages and meeting transcripts.